Error logs won't reveal that a reply was produced with different settings than the app requested. On the Claude Messages API, a model that takes over after a refusal might not have the requested effort level, thinking type or fast mode, and in that case it proceeds with its own default and raises no error. A `fallback_message` entry in `usage.iterations` shows that a fallback model ran. The behavior comes with server-side fallback, the beta feature enabled by the `fallbacks` field.